**Tool arguments arrive all at once when streaming from Claude**

*I set `stream: true` on the tool runner in the Claude API TypeScript SDK, so I thought tool arguments would stream too. Instead `input_json_delta` comes in a single burst. Why?*

`stream: true` alone doesn't stream tool input as it is generated. Unless a tool has `eager_input_streaming: true`, the API buffers each tool-input parameter, and `input_json_delta`, the delta type that carries tool input, arrives in one burst at the end. The flag goes on the tool itself. With `@anthropic-ai/sdk` 0.136.0 or later, pass it to the beta helper `betaZodTool`:

```typescript
import { betaZodTool } from "@anthropic-ai/sdk/helpers/beta/zod";
import { z } from "zod";

const getWeather = betaZodTool({
  name: "get_weather",
  description: "Get current weather for a location",
  inputSchema: z.object({ location: z.string() }),
  run: async ({ location }) => `72°F and sunny in ${location}`,
  eager_input_streaming: true,
});
```

Earlier releases need `{ ...betaZodTool({...}), eager_input_streaming: true }` instead.